`ant` is the command-line interface for the Claude API, and it can be driven by something other than a person at a keyboard. It supports scripting and automation patterns, and Claude Code can use it as well. The `ant apply` subcommand (CLI version 1.30.0 or later), which syncs API resources with files in a repository, has a flag meant for unattended runs:

```bash
ant apply --yes .
```

`--yes` applies the plan without asking for confirmation, and it is required to apply changes when there is no terminal.